After a hand-built compaction, a Claude agent's entire history can be one message. That message has the `user` role, and its content is the marker `[conversation summary]`, a newline, and the summary text:

```python
[{"role": "user", "content": f"[conversation summary]\n{summary}"}]
```

The value of `summary` is `resp.content[0].text`, the text of the first content block in the response to the `client.messages.create` request that did the summarizing. None of the earlier turns stay in the list, so their exact wording and sequence of actions are gone. This is the return value of `demo_compact`, the Python compaction sample published in the Claude Cookbook on March 20, 2026.